Dividing character count by a guessed constant is how a subtitle-translation tool has been sizing its prompts. Scripts arrive in many languages, and the developer wants a number from the Claude API itself before committing to a full generation.

Token counting supplies it. In the Python SDK, `client.messages.count_tokens(...)` takes the model, the messages and the system prompt of the planned request and reports the total in `input_tokens`.

```python
import anthropic

client = anthropic.Anthropic()
system = "You translate film subtitles into English."
messages = [{"role": "user", "content": open("episode.srt").read()}]

count_response = client.messages.count_tokens(
    model="claude-opus-5-6",
    messages=messages,
    system=system,
)
print(count_response.input_tokens)
```

The same `messages` and `system` values then go into `client.messages.create(...)`. The count also feeds a cost estimate: multiply it by the model's input price, $4 per 1M tokens for `claude-opus-5-6`.